**Trailing baseline for nightly drift alerts**

The trailing baseline is the average score of recent nights when a sample of a Claude application's live traffic is graded nightly. It serves as the reference for alerts about drift, the slow loss of accuracy as real inputs change. Alert only on a real drop: a night's score more than two standard deviations below the baseline, which is a bigger change than a normal night brings. Two standard deviations is a starting point to tune for your own traffic.